Teaching AI Fluency is a Claude Academy course that covers how to teach the 4Ds together with two loops. One loop is called Delegation-Diligence and the other is called Description-Discernment. The 4Ds and both loops come up again in the final quiz, alongside the course's strategies for assessment and assignments.